A developer at a logistics company is building an agent that tidies shipment spreadsheets: it has to open files, run shell commands and rewrite rows without a human at the keyboard. Before committing, she wants to know whether choosing a different Claude model would get her a non-beta version of those abilities.

It would not. Those abilities come from the agent toolset in Claude Managed Agents, the set of built-in tools that Claude can use autonomously within a session: `bash`, `read`, `write`, `edit`, `glob`, `grep`, `web_fetch` and `web_search`. The agent toolset is in beta on every model, so an agent on `claude-opus-5-6` and an agent on `claude-sonnet-5-6` use it under the same beta status. She enables it with `agent_toolset_20260401` when creating the agent, and sends the beta header `managed-agents-2026-04-01`.